The user-level Zoom Team Chat API has three typical needs attached to it in the API reference of the Zoom plugin's team-chat skill. The first is listing channels, the second is posting to a channel or a direct message (DM), and the third is thread replies. The Zoom plugin is a partner-built Claude plugin for planning, building and debugging Zoom integrations, found in Anthropic's knowledge-work-plugins repository on GitHub.